A fund's chief of staff uploads a dozen quarterly decks and asks Claude to find AI projects worth funding. None of the decks says when each company is expected to be sold, and he is surprised to be asked questions before any results appear.

Those questions come from the `ai-readiness` skill in the private-equity plugin of Anthropic's anthropics/financial-services repository. When the materials don't make the answers obvious, the skill has Claude ask two things up front. The first is the hold period remaining for each company, meaning how long the fund will keep owning it, because AI payback matters less 12 months from exit. The second is whether any portfolio company has already deployed something that worked. He can answer both in a short reply, company by company.